**Finding reused, withheld and SOCKS proxies in the log**

Claude Desktop on 3P (third-party inference) leaves a trace in `main.log`, in the app's logs directory, for several proxy outcomes. If the operating system answers with a direct connection, a SOCKS proxy, or nothing, and the app reuses its last proxy, the line to look for is `Keeping system proxy`. A local Code session that was given no proxy corresponds to a line containing `handing out no proxy`. A SOCKS answer from the OS produces `Skipping SOCKS proxy entry`.